Protenix, one of three programs in the Binder Gauntlet screen, gave several best-of-five ipSAE values in the PD-L1 back-test that rested on only one or two seeds, with the remaining seeds showing near-zero interface confidence. Natural PD-1 had one seed at 0.85 and four at 0.01. Avelumab's single-chain variable region was placed by two seeds in one orientation and one seed in the other, and BMS-936559 light–linker–heavy by one seed. Both ESMFold2 configurations placed every binder they recognised on all five seeds.